Claude Haiku 5.5's tokenizer is the same one found in Claude 4.7 and later models. Given identical input text, it yields approximately 30 percent more tokens than Claude Haiku 4.5 does, with the exact increase depending on the content. A set number of tokens therefore holds less text, and a `max_tokens` limit tuned for Claude Haiku 4.5 might cut off equivalent output. Messages API requests, responses and streaming events keep their shape, so the change affects only what is measured or budgeted in tokens.